Claude Opus 4.8 is a legacy Anthropic model that was released on May 28, 2026. Its lifecycle status is listed as "Active (legacy)", and it can still be used. Retirement will come no sooner than May 28, 2027. The current Opus model is Claude Opus 5.6, and Anthropic suggests that developers who use Claude Opus 4.8 consider migrating to it.